Daniel leads a support team at a property listings site. Customers' pages are being wired for shared browsing, and he asks his engineer whether they must also design and code the whole screen his staff will work in.

The setup in the Cobrowse get-started guide of the partner-built Zoom plugin for Claude answers this with a Zoom-hosted agent portal. A Zoom Cobrowse SDK session has two roles. The customer side integrates the SDK into its website, while agents connect by embedding an iframe that loads the portal. Daniel's engineer writes a page containing the frame:

```html
<iframe
  id="agent-iframe"
  width="1024"
  height="768"
  src=""
  allow="autoplay *; camera *; microphone *; display-capture *; geolocation *;"
></iframe>
```

The `src` begins empty, and a script fills it with the portal address after fetching the agent's token. The agent then enters the customer's PIN inside the iframe.